A board member asks Andre, head of sales at a SaaS (software as a service) company, whether his win rate is good or merely normal. His CRM shows his own team's results but nothing about other companies, and his usual fix is an afternoon of searching for industry figures.

Research in Claude.ai fits the question. With Research enabled, Claude can compare a user's internal sales data with current market intelligence.

Andre keeps his CRM connected so that Claude can pull his metrics, enables Research, and requests the market context:

```
Pull my metrics, then research industry benchmarks for SaaS
companies our size. How do we compare on win rate and sales cycle?
```

Claude combines the internal numbers with the external benchmarks, comparing his win rate and sales cycle with those of similarly sized SaaS companies.